**Finding spend per cost code in Claude Enterprise**

Someone looking for Claude Enterprise spend broken down by charge code or client-matter number goes to Usage > Spend by project. In that view, spend is grouped by the tags set on the organization's projects, and the grouping takes in most project spend. The feature behind it is project tags, which Anthropic's Claude changelog listed as a beta on November 6, 2026.